An event-ticketing company's back office runs on PHP. Its developer found a colleague's Python snippet that lists the company's Claude add-ons and cannot tell where the same calls live in his own language.

Both use the Plugins API, which serves Claude Enterprise organizations only. The colleague's Python SDK code reaches it through `client.organization`:

```python
client = anthropic.Anthropic()

plugins = client.organization.plugins.list(owner_type="organization", limit=20)
```

The spelling of that entry point depends on the SDK language:

| Language or tool | Entry point |
| --- | --- |
| PHP | `$client->organization` |
| C#, Go | `client.Organization` |
| Java, Rust | `client.organization()` |
| `ant` CLI | `ant organization` |

The PHP port therefore starts from `$client->organization`. No key appears in the Python snippet because, like Anthropic's examples, it takes the Enterprise Admin API key from the `ANTHROPIC_API_KEY` environment variable.